**Q: Am I right that the Origin plugin for Claude only knows about devices, and has nothing on the people or prompts involved?**

No, its scope is wider than devices. According to the Origin plugin's listing in the Claude marketplace, Origin Analytics connects Claude to your live endpoint telemetry, meaning data reported from your organization's devices, through a typed analytics graph. The listing says that graph spans five kinds of things: endpoints, identities, sessions, prompts, and files. Endpoints are one part of it, but identities and prompts are covered as well, alongside the sessions and the files. The listing describes the telemetry as live.